**Summaries end mid-sentence since the upgrade to Claude Haiku 5.5**

*Same prompts, same `max_tokens` we tuned on Claude Haiku 4.5. Our dashboard also shows bigger `usage` numbers. Are these related?*

They can be. Claude Haiku 5.5 counts the same text as more tokens than Claude Haiku 4.5 does, approximately 30 percent more depending on content. Three effects follow:

- The `usage` fields, and the results of token counting, are higher for identical text.
- Any fixed number of tokens holds less text than before.
- A `max_tokens` limit sized for Claude Haiku 4.5 might cut off output of equivalent length.

Your dashboard reflects the first effect, and the clipped summaries match the third. Revisit the limit using Claude Haiku 5.5 counts, and remember that thinking on Claude Haiku 5.5 also counts toward `max_tokens`.